**We're building an Android app for our field technicians and want Zoom calls inside it. I assume that means designing our own meeting screen from scratch?**

Not in the field-service scenario that the partner-built Zoom plugin for Claude describes in its Android Meeting SDK skill. There, the technician app embeds the meeting in the default UI, with no custom meeting screen listed. Technicians get into the meeting with attendee join tokens, which come from your backend. On top of the embedded meeting, the app adds device telemetry and service-quality diagnostics. The plugin, found in the anthropics/knowledge-work-plugins repository, names this pattern "Field-service meeting embed" and lists it first among its three Android scenarios.